Problem context shows where the line falls when Claude draws on curriculum materials from the Learning Commons Knowledge Graph connector: those materials may inform it, but a problem context may never be copied verbatim. The same ban on word-for-word reuse covers student-facing text, teacher notes, comprehension questions, investigation prompts, discussion questions and activity narratives. Besides problem context, the materials may influence only a lesson's structure, scope, text selection, phenomenon selection and lesson-arc design. The requirement that the writing be original is the copyright guardrail of `k12-lesson-plan-creation`, an Anthropic skill for K-12 teachers.